A user's locale, memory toggle, and **Instructions for Claude** text in Claude Desktop on third-party (3P) are user-level preferences, and the app writes them under `local-agent-mode-sessions/` in its application-data directory, to a file named `cowork_account_settings.json`. The name that a user asks Claude to call them goes into that same file in Claude Desktop 20.3155.0 or later. The profile photo picked under **Settings > Account** is kept separately: in 20.3155.0 or later it is in `local-agent-mode-sessions/.../cowork_profile_photos.json`.